On a museum's server sits a folder of exhibition catalogues in PDF form. The developer building the museum's audio-guide scripts in Ruby wants to hand one of them, `catalogue.pdf`, to Claude straight from disk.

The Files API fits: it takes an upload and returns an object whose ID can be cited in a message. In the Anthropic Ruby SDK 1.64.0 or later, the method is `client.files.upload`, and no beta header is involved. A file on disk takes three steps. Load Ruby's `pathname` library, turn the location into a `Pathname`, and wrap it in `Anthropic::FilePart` together with the content type.

```ruby
require "pathname"

file = client.files.upload(
  file: Anthropic::FilePart.new(Pathname("catalogue.pdf"), content_type: "application/pdf")
)
```

The `Pathname` matters, because a plain `String` would be uploaded as the file's contents instead of being opened as a path.